**Listing who joined or left a Zoom Video SDK session on Linux**

Arrivals and departures reach a bot as a list of users rather than a single user. The Zoom plugin's Linux Video SDK example guards against a null list, reads its size with `GetCount()`, walks it by index with `GetItem(i)`, skips null entries, and prints each `getUserName()`. The list has the type `IVideoSDKVector<IZoomVideoSDKUser*>*` and arrives alongside an `IZoomVideoSDKUserHelper*` in the `onUserJoin` and `onUserLeave` callbacks.

```cpp
void BotDelegate::onUserLeave(IZoomVideoSDKUserHelper* pUserHelper,
                             IVideoSDKVector<IZoomVideoSDKUser*>* userList) {
    if (!userList) return;

    int count = userList->GetCount();
    printf("[EVENT] %d user(s) left\n", count);

    for (int i = 0; i < count; i++) {
        IZoomVideoSDKUser* user = userList->GetItem(i);
        if (user) {
            printf("  User: %s\n", user->getUserName());
        }
    }
}
```